**Restoring blocked plugins in Claude Desktop (Enterprise)**

Getting plugins back in Claude Desktop, when a Claude Enterprise organization's synced plugins are blocked in Cowork and the Code tab, is a step that the organization's owners take. According to Anthropic's December 7, 2026 changelog entry, it involves turning on two settings: "Plugins and skills" along with "Cloud code execution and file creation".